**Off until an admin turns it on: two Claude Code features**

A Team or Enterprise member signed in to Claude Code with a claude.ai account may find two features missing that a Pro, Max, or Ultra subscriber has. In these organizations the features start off and stay off until an organization admin enables them, a status called Admin-enabled. The two features are Skills from MCP servers and Channels. Separately, the HIPAA configuration disables some plan features in Enterprise organizations that have it applied.